**Q: My understanding is that totals in a datapack-builder workbook are live Excel formulas and that the three statements are linked to each other. Can you confirm?**

That's correct. The datapack-builder skill in Anthropic's financial-services repository (investment-banking plugin) requires all subtotals and totals to be formula-based and tells Claude to avoid hardcoding any calculated value. The links between statements come with slightly different conditions. The balance sheet is linked to the income statement where appropriate, and the cash flow statement is linked to both the income statement and the balance sheet. Claude is also told to create cross-tab references, meaning formulas that point from one tab to another, for validation.